`vertex`, `google-cloud` and `foundry` are Cargo features of the Anthropic Rust SDK (in beta) that each enable a cloud platform client. The `vertex` feature and `vertex` module are for Claude Models on Google Cloud (Google managed). The `google-cloud` feature, whose module is spelled `google_cloud` with an underscore, is for Claude Models on Google Cloud (Anthropic managed). The `foundry` feature and `foundry` module are for Microsoft Foundry.

```rust
use anthropic::platforms::vertex;       // feature: vertex
use anthropic::platforms::google_cloud; // feature: google-cloud
use anthropic::platforms::foundry;      // feature: foundry
```